**Q: If I switch on "Allow members to export their own data" in claude.ai, can people download each other's conversations?**

No. The **Allow members to export their own data** toggle does not expose one member's data to another. Each member of the workspace can download only their own history.

The toggle enables member data export on claude.ai Team and Enterprise workspaces, where it is off by default. A workspace owner turns it on under **Organization settings > Data and privacy**, and members need it to import their workspace chats and projects into Claude Desktop on third-party (3P), the mode that uses an organization's own inference provider. It can't be turned on in a HIPAA-ready organization.